**Configuring a lead to use a cheap helper and its own copies**

A lead on `claude-opus-5-6` may need a low-cost reader for most questions and a full-strength copy of itself for an occasional large sub-analysis. Claude Managed Agents (beta) covers both with one argument to `client.beta.agents.create` in the Python SDK. The reader's ID (`worker.id`, from an agent created beforehand) appears for threads and for workflow runs, while the self entry appears for threads only. A copy has the lead's model, system prompt and tools but cannot delegate further. The argument is `multiagent`, of type `multiagent_20261001`.

```python
lead = client.beta.agents.create(
    name="Research lead",
    model="claude-opus-5-6",
    multiagent={"type": "multiagent_20261001",
                "subagents": {"type": "enabled", "predefined_agents": [worker.id, {"type": "self"}],
                              "inline_agents": {"type": "disabled"}},
                "workflows": {"type": "enabled", "predefined_agents": [worker.id],
                              "inline_agents": {"type": "disabled"}}},
)
```